**Deciding whether a compaction scheme needs rewriting**

A team whose app summarizes old turns and keeps recent ones should measure before assuming that a rewrite is needed. On Claude models with preserved thinking, such as Claude Haiku 5.5, the retained turns' thinking no longer matches the edited history. Keeping the scheme means losing that reasoning, and the two ways to do so lose identical blocks. One is an explicit strip in the app's code, deterministic and recorded. The other takes a single field on the Claude API request. That single-field route is `drop_block`, and an eval run with it set shows the cost of the existing scheme.